Two code paths call the Claude API in a screenwriting feedback tool. A "deep review" path sends a script to `claude-fable-5-1` with a beta header, and a lightweight chat path handles follow-up questions without one. During one review the model refuses, another model completes the notes, and the writer then asks a follow-up through the chat path.

The review path uses Resumable Messages, the beta that lets another model take over a refused turn and opens its output with a `fallback` block. After such a fallback, later requests must keep the `resumption-2026-10-08` beta header. The chat path therefore has to add it for this conversation.

A workable design flags any conversation whose history holds a `fallback` block and attaches `resumption-2026-10-08` to each request that follows. Those requests also send every complete block back as it was received.